**Q: My understanding is that the portfolio-monitoring skill in anthropics/financial-services only takes Excel files. Do I need to convert the PDFs our companies send?**

No conversion is called for. In its first step, the skill from the valuation-reviewer agent plugin has Claude accept a portfolio company's financial package as an Excel workbook, a PDF or a CSV. From that package Claude is told to extract six key financials: revenue, EBITDA (earnings before interest, taxes, depreciation and amortization), cash balance, debt outstanding, capex (capital expenditure) and working capital. The ingestion step then has Claude identify the reporting period and compare it with both the prior period and the budget or plan.